**I typed "approved" to the Claude for commerce merchant agent and the restock didn't go through. Bug?**

That is the intended behavior. In the Claude for commerce blueprint, an approval typed in chat approves nothing. The restock is a staged change (a proposed write shown as a preview card), and it applies only once a person approves it outside the conversation.

Where you approve depends on the runtime:

- **Messages API:** a button in the merchant portal.
- **Claude Agent SDK:** a confirmation prompt in the console.
- **Claude Managed Agents:** an always-ask permission policy on the apply tool.

Use the mechanism for your runtime. The store's guardrails, such as restock size, are checked again when the change is applied.